Ten tools give Claude its means of working with Google Chrome through one marketplace extension. Five of them refer to tabs in their names: `get_current_tab`, `list_tabs`, `close_tab`, `switch_to_tab` and `reload_tab`. The other five are `open_url`, `go_back`, `go_forward`, `execute_javascript` and `get_page_content`. This set of ten belongs to Control Chrome, which is listed in the Claude plugin marketplace.